**Which financing products does the lending skill in Claude's "[Retiring] Intuit QuickBooks" plugin cover?**

The `lending` skill deals with QuickBooks Capital small-business financing, and its description names four offerings. They are the QuickBooks Term Loan, the Line of Credit, the Intuit Business Credit Card and the QuickBooks Business Loan Marketplace. The description specifies that the Intuit Business Credit Card is issued by WebBank. `lending` is one of six skills in the "[Retiring] Intuit QuickBooks" plugin on the Claude marketplace, a connector that leaves the directory on Dec 22, 2026 and stops working in January 2027.